`query`, imported from `@anthropic-ai/claude-agent-sdk`, starts a Claude Agent SDK session in TypeScript. It takes a `prompt` and an `options` object, and its messages are read with `for await`. This program summarizes a project's open TODOs and prints the answer once a successful result message arrives:

```typescript
import { query } from "@anthropic-ai/claude-agent-sdk";

for await (const message of query({
  prompt: "Summarize the open TODOs in this repo",
  options: {
    model: "claude-sonnet-5",
    allowedTools: ["Read", "Glob", "Grep"],
    maxTurns: 8,
    cwd: "/path/to/repo",
  },
})) {
  if (message.type === "result" && message.subtype === "success" && !message.is_error) {
    console.log(message.result);
  }
}
```

Replace `cwd` with a real project path before running it.